**Q: My requests to Claude Code are usually things like "make it faster" or "fix the button." What would a sharper version look like?**

State a measurable or precise target. These examples from the Claude Code prompt library show how.

For performance, give the current number and the goal:

```
optimize the search query to bring p95 latency from 2s down to under 500ms
```

For a visual bug, say which element is off, by how much, and where:

```
the login button extends 20px beyond the card border on mobile. fix it.
```

For a port to another language, name what has to stay the same:

```
port this Python module to Rust, keeping the same public API and test behavior
```

Put in your own measurements, elements, and languages before sending.